**Questions and answers: starting a preserved-thinking migration**

Preserved thinking is the check, on Claude models such as Claude Fable 5.2 and Claude Sonnet 5.5, that a replayed `thinking` block still matches the conversation before it.

*We use the Claude Agent SDK. Is there anything to do?* Nothing, if the SDK manages the history and receives an unchanging system prompt. History managed by Claude Managed Agents, Claude Code or claude.ai needs no migration either.

*Can we replay old captures on Claude Fable 5.2 as they are?* Convert them first. That model rejects an assistant prefill as the last message, a `tool_choice` of `any` or `tool`, `thinking.type` of `enabled` or `disabled`, and non-default `temperature`, `top_p` or `top_k`. The rejection happens ahead of the check.

*What does `thinking_mismatch_allowed` mean?* A thinking block failed the check on a request that received no error. One entry appears per failed block when the `thinking-binding-controls-2026-08-01` beta header is sent without the `prefix_mismatch_behavior` field.

*How do we see whether a request gets the error?* Send the target model one of its own histories, edited ahead of a thinking block, with that header and without the field. Compare it with the unedited request. A 400 unique to the edited version is the error, and mismatch entries show that none was raised.

*Our probe returned an empty array. Are we safe?* An empty array is no evidence either way. A 200 from the Message Batches API is equally uninformative, because it returns 200 in both cases.

*Is the beta passed the same way everywhere?* No. The name is shared among platforms that offer it, but the method differs. Check it for your target: the Claude API, Amazon Bedrock, Google Cloud Vertex AI, Microsoft Foundry or Claude Platform on AWS.